Finance teams, teams that do financial planning and analysis (FP&A), and the business leaders who plan alongside them make up the intended audience of one plugin in the Claude marketplace. The plugin's page puts it this way: "Built for FP&A and finance teams and the business leaders they plan with." The plugin in question is Abacum's.